**A second team here just started using Claude in its own AWS account. Our first account is linked to Anthropic, so is theirs covered too?**

No, the new account needs its own link if it should have the same Anthropic programs. A linked cloud account is one AWS account, Google Cloud project, or Azure subscription that you've proved you administer.

Linking is the right tool in three situations:

- You use Claude through AWS, Google Cloud, or Microsoft Azure and want an Anthropic program to apply there.
- You begin using Claude in another account, project, or subscription that needs the same programs, which is your case.
- You send user profile IDs from Claude Models on Google Cloud (Google managed) or Amazon Bedrock.